**Setting up, renaming and retiring a sales group**

A software reseller is opening a Lisbon office, and Beatriz in revenue operations must add a group for it in Zoom, look it over, correct its name later, and remove an obsolete group.

The Zoom Revenue Accelerator API creates a team with a POST to the singular `/zra/team` path. The other three actions address one team through its `{teamId}`:

```
POST   /zra/team            CreateTeam
GET    /zra/team/{teamId}   GetTeamDetail
PATCH  /zra/team/{teamId}   UpdateTeam
DELETE /zra/team/{teamId}   DeleteTeam
```

GET returns the team's detail, PATCH updates the team name, and DELETE deletes the team. The right column gives operation IDs from Zoom's OpenAPI document; `UpdateTeam` sounds broad, but its summary is "Update Team name". The Zoom plugin in `anthropics/knowledge-work-plugins` lists these in its Revenue Accelerator reference, with the base URL `https://api.zoom.us/v2`.